# Decision guide: where to make a provisioning change in Claude for Government

With a directory connected through SCIM, access settings are spread over the tenant portal, the organization admin portal and the directory itself. Match your goal to the place.

| Goal | Where to do it |
|---|---|
| Set up the SCIM base URL and secret token | Tenant portal, **Identity and access** page, under **SCIM provisioning**. This is done once for the whole tenant. |
| Route a directory group to an organization | The same **Identity and access** page, under **Provisioning rules** |
| Give a group's members a seat tier (their Claude models and usage limits) or a role (admin portal access) | Organization admin portal, **Group mappings** |
| Make someone Primary Owner | **Users** page, since a group cannot be mapped to that role |
| Change a member's tier or role permanently | The directory or group mappings |

**Choosing Group mappings.** This page suits organization owners who want directory groups to drive tiers and roles automatically. You can pick any group synced to the tenant, and your mapping affects only your own organization's members. If you are adding your first role mapping, use a group that contains every Owner and map it to **Owner**, because an Owner outside that group can lose access to the portal.

**Choosing the Users page.** Manual edits there may not last. While provisioning is connected it is the source of truth, and the next reconciliation (the pass that applies directory pushes to the user list) can overwrite a role or seat tier that you set by hand. Setting someone to **Unassigned** can be overwritten in the same way.